**Q: Sometimes Claude Code looks frozen while it writes a big file. Is it hung, or is there a setting behind this?**

It may be a matter of fine-grained tool streaming, which sends tool inputs as Claude generates them. When that streaming is off, a long file write can appear stuck. The environment variable `CLAUDE_CODE_ENABLE_FINE_GRAINED_TOOL_STREAMING` controls it. Streaming is the default on the Anthropic API with Claude Code v2.1.361 or later, and also for some models on Amazon Bedrock and Google Cloud's Agent Platform. It is off by default when an `ANTHROPIC_*BASE_URL` variable points at a gateway or proxy. A value of `0` opts out, so check that nobody set it that way:

```bash
echo $CLAUDE_CODE_ENABLE_FINE_GRAINED_TOOL_STREAMING
```